**Q: I'm new to this. My understanding is that I log in to the Validity Engage plugin for Claude with my Litmus credentials. Is that right, and do I need an account at all?**

Yes on both counts. The Validity Engage plugin for Claude requires an authenticated Validity account, and the way users sign in is with their Litmus login. Without that authenticated account, the plugin's requirement isn't met. So the account you need is a Validity one, while the credentials you type at sign-in are your Litmus ones. That sign-in is the condition for having Claude retrieve Inbox placement, Deliverability, and Competitor Intelligence & Inspiration data from Validity Engage.